A developer at a recipe-planning app keeps personal API credentials exported in a shell profile for quick experiments. The same terminal is about to be used to update the company's agent server, which runs in containers on a single host.

Those exported values can end up in the server. In a Docker Compose deployment of self-hosted Claude Managed Agents, Compose passes the values of three environment variables to the server, and the server then uses them for model calls. To prevent that, clear them in the terminal where the upgrade's Compose commands will run:

```bash
unset ANTHROPIC_BASE_URL ANTHROPIC_API_KEY ANTHROPIC_AUTH_TOKEN
```

If the developer skipped this step, the recipe app's server would make its model calls with whatever base URL, key or token the shell held. The command belongs to terminal setup, ahead of the upgrade's Compose commands.